**Q: My Managed Agents session reports cache reads and writes, but I never enabled caching. Did I flip a setting by accident?**

You didn't change anything. In Claude Managed Agents, prompt caching (reusing an already-processed prompt prefix) is always on, so no opt-in step exists. Entries use a 5-minute lifetime by default, and the session's usage is exactly where cache reads and writes are supposed to appear. The surprise probably comes from the Messages API, which behaves differently: there you have to opt in by adding `cache_control`, either at the top level of the request or on individual content blocks.